**When a `cagt_` ID may stay unmatched**

Turning the channel identifier on a Claude Tag Activity Feed event into something recognizable in Slack is not always possible. The identifier is an agent ID beginning with `cagt_`, and calling the beta Claude Tag API for Claude Enterprise organizations won't help, as none of its responses hold it. The link is stored on an event tied to setup, provided the feed recorded one: `ccr_agent_slack_binding_created`. There, `slack_team_id` and `slack_channel_id` give the Slack IDs, the second being empty when the agent is a workspace.